Bringing its weight management coaching to more people, while keeping human coaches in place, was the goal that led Wondr Health to partner with the AI-native engineering firm Blank Metal. Over three sprints they built an AI layer meant to extend those coaches, with Claude accessed through Amazon Bedrock. The work began with onboarding, and Anthropic's case study described that first phase as built, tested and heading into a beta rollout. The coaching layer is named Wonda.